A perfectly valid Claude API message could be rejected by older Claude Code builds because of how an LLM gateway labeled it. Some gateways send the non-streaming reply with a content type other than JSON, for example `text/plain`, and the turn then ended with the error `API returned an empty or malformed response`. That behavior applied to Claude Code versions earlier than v2.1.271.